**An old tutorial and a newer model**

Following a blog post written for an earlier Claude model, a hobbyist building a chess-lesson app starts working out how many tokens to set aside for the model's reasoning on each position. Her app targets Claude Sonnet 5, and she is unsure whether the advice carries over.

The post describes extended thinking, the manual mode on earlier Claude models in which the developer supplies a `budget_tokens` value. Claude Sonnet 5 uses a different mode called adaptive thinking. There the model decides how much to think, and the developer steers it with the `effort` parameter instead of fixing a token count.

So the arithmetic can be dropped. Adaptive thinking is on by default on Claude Sonnet 5, and `effort` defaults to `high` on the Claude API. Her remaining decision is which effort level suits each kind of lesson.